**We're adding transcription to our app and I came across the Node proxy pattern in the Zoom plugin for Claude. When is it actually meant to be used?**

The Zoom plugin's scribe skill names two situations for its Fast Mode Node Example, a small backend proxy for synchronous transcription with Zoom Scribe. The first is when the caller uploads a file to your backend and you forward that file as multipart. The second is when the caller already has a media file accessible at a URL, in which case you submit the JSON URL form, a JSON body whose `file` field comes from the caller's request. One `POST /transcribe` route covers both, choosing the multipart path when an upload is present and the JSON path when it is absent.